**We've run async tools for a while and treat every `exhausted` error as a pause that leaves scripts alone. Does that hold if the thread loses permission to use its model?**

It doesn't. An `exhausted` error is a `session.error` event whose `retry_status` has the type `exhausted`, and in Claude Managed Agents (beta) with async tools not all of them are stops. When one occurs because the thread isn't allowed to run, or isn't allowed to use its model, the server ends the thread's scripts and closes their calls.

A handler should therefore expect results with `is_error` set to `true` for calls that were open, even those waiting on your answer. Sending an answer afterward has no effect on a closed call, although the thread can still go `running` and then idle again.